An onboarding buddy for new hires at a SaaS company finds the user guides but never the main marketing site or the API reference. Its web search filter lists a single entry, `docs.example.com`.

That entry explains the gap. In the domain filters of Claude's web tools on the Claude API, a specific subdomain restricts results to that subdomain alone, so `docs.example.com` returns nothing from `example.com` or `api.example.com`. A parent domain works the other way: subdomains are included automatically, and `example.com` already covers `docs.example.com`. The fix is to list the parent:

```json
{
  "type": "web_search_20250305",
  "name": "web_search",
  "allowed_domains": ["example.com"]
}
```

Writing `*.example.com` to catch every subdomain is not an option. A wildcard in the domain part is invalid, and the parent entry makes it unnecessary.